A skincare founder asks for a few extra seconds on every segment of her ad so that nothing feels rushed. Only her last segment has something happening after the words, a smile while holding up the jar.

The QuickDesign skill in the anthropics/claude-plugins-community repository tells Claude to add 1-2 seconds of padding to a Seedance 2.0 segment in just two cases. One is a meaningful gesture or beat after the speech, such as a turn to camera with a smile, which needs about 1s. The other is a closing segment that needs visual breath to land the CTA (call to action), where 1s lets the smile, wave or product hold register. Her closer qualifies.

The skill warns against padding just to "be safe". Seedance fits the audio to the requested duration, so extra time becomes dead air or stretched mouth movement.